# Recorder Assistant Compared with Meeting Copilot in the Zoom Plugin's Electron Skill

The Zoom plugin, a partner-built Claude plugin kept under `partner-built/zoom-plugin` in Anthropic's `knowledge-work-plugins` repository, has a Meeting SDK Electron skill for desktop apps that embed Zoom meetings. A high-level scenarios page in that skill outlines four app types: the desktop internal meeting client, the compliance-focused recorder assistant, the support operations dashboard and the AI-assisted desktop meeting copilot. Two of the four, the recorder assistant and the copilot, mention raw data, and they send what they gather to different places.

| | Compliance-focused recorder assistant | AI-assisted desktop meeting copilot |
|---|---|---|
| How the meeting is joined | A controlled join flow for operator accounts | A join through the Electron SDK |
| Modules involved | Recording and raw data modules | Raw data or AI-related modules |
| What the modules do | Capture meeting artifacts | Feed AI services, local or remote |
| Where the result goes | An internal compliance pipeline | A side panel with live summary and action extraction |

The wording on modules is different in each case. The recorder assistant uses recording and raw data modules together to capture artifacts. The copilot is described with an "or": either raw data or AI-related modules supply its AI services, and those services can be local or remote.

The endpoints differ as well. In the recorder design the captured data moves onward into an internal compliance pipeline. In the copilot design the output comes back into the app, where a side panel shows a live summary and the action items extracted from the meeting. Of the two, only the recorder assistant names who joins, which is operator accounts.